**The prefix check on thinking blocks from another model**

The prefix check, part of preserved thinking on the Claude API, verifies that the conversation before a replayed `thinking` block is unchanged. It covers more than a model's own blocks: any model able to read another model's block runs the check on that block as well. In observations from 2026-10-14, a block produced by Claude Sonnet 5.5 or Claude Haiku 5.5 and replayed to Claude Opus 5.5 reported `[]`, meaning no findings, when the history was untouched. After an edit to the first user message, the same replay ended in a `prefix_binding_mismatch` drop.